A colleague hands a landscaping-software developer a working recipe for attributing Claude requests to individual garden contractors in Microsoft Foundry. Before copying it, she checks her own deployment and sees that it is hosted on Azure, while the colleague's is hosted on Anthropic.

That difference decides the next step. User profiles represent end customers, and their IDs attribute requests to them. The documented setup for Claude in Microsoft Foundry is written for deployments hosted on Anthropic: create profiles in a Claude API organization, have the organization holding the Foundry resource linked, then send the `anthropic-user-profile-id` header.

For a deployment hosted on Azure, the instruction is different and short. Contact your Anthropic account team before you send any user profile IDs. She should leave the IDs out of her requests until she has done so.